An engineer at a travel-booking startup signed in as organization admin to create a workspace with Terraform. Next he wants to update an itinerary agent, yet his terminal is still using the admin sign-in.

The login `ant auth login --profile admin --scope org:admin --base-url https://api.anthropic.com` makes `admin` the active `ant` profile as a side effect. Claude Managed Agents resources in the beta Anthropic Terraform provider need a credential acting in one workspace, so he must switch back. Before the admin login, the routine is to run `ant profile list` and note the profile marked `*`. Afterwards:

```bash
ant profile activate <profile>
```

If nothing was marked, or `admin` was, he activates another workspace login instead. With no workspace login at all, `ant auth login --profile default` creates one.